Finding which of 20 employees went over budget is expensive with traditional tool use on the Claude API: the model is visited 20 times, and thousands of expense line items accumulate in its context. The material can drop from hundreds of kilobytes to a few lines if Claude writes a single script that makes every lookup and reports only the employees above their limits. Programmatic tool calling, where Claude's code calls your tools from a code execution container, provides that approach.